A team can reach Claude through its own Google Cloud project, govern access with Google Cloud IAM, and pay through Google Cloud Marketplace, while Anthropic operates the Claude API that serves the requests. This offering, launched October 22, 2026, is named Claude Models on Google Cloud (Anthropic managed). Requests to Claude Opus 5.5 on it can use fast mode for quicker output.